Looking at a histogram of reply lengths, the developer of a test-writing agent for a scheduling app sees that nearly every turn is short. Sizing the reply limit to fit the typical turn with some margin seems reasonable.

In agentic work, the typical turn is the wrong guide for `max_tokens`, the Claude API cap on one response. Almost every turn finishes far below 16,384 tokens, but one longer turn ends the whole attempt. A higher cap buys room for that rare long turn.

Anthropic's internal repository-task benchmark shows how lopsided this is. With a higher cap, only 1.7% of Claude Fable 5.2's turns passed 16,384 tokens, yet a 16,384 cap ended 85% of its attempts. The developer should size for the longest turns: 64,000 for agentic work, or the maximum of 128,000 when a single cut-off attempt is costly, with responses streamed.